**A 400 from an artifact activity filter**

When `GET /v1/organizations/analytics/artifacts` in the Claude API answers a filtered request with status 400, one cause is a dimension the endpoint does not support. Artifact activity can be scoped by MIME type (`artifact_type`, e.g. `text/markdown` or `other`), by sharing state (`is_shared`, either `true` or `false`), by surface (`product`), by group (`rbac_group_id`) or by member (`user_id`, using the tagged `user_...` form that responses emit). Those five names are the only dimensions that `filter[]` recognizes on Get Artifact Activity.